**Q: Our service creates its Claude agent in startup code on every boot. It feels wrong. Is there a recommended layout instead?**

Treat the agent as configuration. Agents and environments are relatively static resources, so the recommended pattern with Anthropic's `ant` CLI is to keep them as files in your repository: agent definitions under `agents/`, environments under `environments/`, and `claude-lock.json` in the repo as well. Sync them with:

```sh
ant apply
```

You can run that by hand or from CI, typically once per deploy. When you need to inspect or debug a resource, do it from a terminal with `ant`, using calls such as `list` and `retrieve` or the `--debug` flag. Application code then keeps only the dynamic part, sessions and events, through the SDK.